**Where's the setting to switch on the new Claude for iOS look? I've been through every menu.**

There isn't one: the refreshed look for Claude for iOS has nothing to turn on. Two requirements apply. Your device has to run iOS 26 or later, and the Claude app has to be up to date. Check both if you still see the old design. If your device and app already meet them, keep in mind that Anthropic is rolling the new look out gradually, so it may not have reached you yet.